Legacy Model Context Protocol (MCP) servers do not react uniformly to an unknown request sent before their handshake: the error depends on the implementation, and some servers send nothing back. A stdio client that probed with `server/discover` and watched for just one error code would therefore miss some legacy servers. For this reason, specification 2026-07-28 states that a client MUST NOT tie its fallback to the `initialize` handshake to one particular code.